**Q: Should I load my MCP server with general-purpose prompts so it covers as much ground as possible?**

Narrower is the better direction. Prompts on a Model Context Protocol (MCP) server, the ready-made instructions that clients can use, work best when they are specialized for the domain that the server handles. A document management server might provide prompts that format, summarize or analyze documents. A data analysis server might provide ones that generate reports or visualizations. Start from what your server is for and choose the tasks in that area. The aim is prompts so well crafted and tested that users choose them over writing their own instructions.